**Line numbers in `view` results**

Line numbers in a `view` result are prefixes that the application adds to each line of a file before returning it to Claude, as in `1: def is_prime(n):`. The text editor tool (`str_replace_based_edit_tool`) in the Claude Messages API does not require them. They are nonetheless essential for successful use of two parameters: `view_range`, which examines a specific section of a file, and `insert_line`, which adds content at a precise location.

```json
{
  "type": "tool_result",
  "tool_use_id": "toolu_01AbCdEfGhIjKlMnOpQrStU",
  "content": "1: def is_prime(n):\n2:     \"\"\"Check if a number is prime.\"\"\"\n3:     if n <= 1:\n4:         return False"
}
```